**What's the point of the five-day wait and the recorded vote for MCP governance amendments?**

They serve input and accountability. In SEP-2085 (created 2025-12-05), an amendment to the Model Context Protocol governance structure must stay open for comment for at least five days before voting, which gives affected parties time to review it and respond. Five days is a minimum. The Core Maintainers' vote is then recorded, and that transparency makes them accountable and leaves a historical record of governance decisions. SEP-2085 itself has Final status and preserves the design as accepted, so changes made later do not appear in it.